Changing one rate limiter for a workspace on the Claude API does not require resending the values of the others. Omitting a limiter type from the request neither clears nor alters it, and the type stays at whatever value it already has. Only the types listed in the `limits` array are affected. That is how the beta Set Workspace Rate Limits endpoint, `POST /v1/organizations/workspaces/{workspace_id}/rate_limits/{rate_limit_id}`, treats its request body.